Paying for API usage through a Claude Console account is one way into the Claude Code extension for VS Code, and the sign-in screen can offer two buttons for it. To avoid creating an API key, look for **Anthropic Console (no API key)**, which you can use if it is shown. The other path has Claude Code create an API key in your Console organization during sign-in, and its button reads **Anthropic Console**.